**Minimum Claude Desktop versions for artifact app policy keys**

Claude Desktop 6.6395.1 or later on macOS, and 6.6395.0 or later on Windows, is required for the device policy (MDM) keys that turn off artifact apps (beta), their app permissions, or their full access. Update Claude Desktop before adding the keys. The order matters on Windows, where an older version that doesn't know the keys can turn off computer use.